The `-config` file of `cma-server check-gateway`, the command that tests an MCP gateway for self-hosted Claude Managed Agents with valid and invalid agent tokens, is separate from the server's settings file. It holds only copies of the `mcp` and `agent_identity` sections, plus `limits.mcp_call_timeout` if the server sets it. In the copy, `key_file` points to the signing key on the machine that runs the command, such as `./agent-identity/signing-key.pem`. If the directory was moved into `compose`, the path is `./compose/agent-identity/signing-key.pem`.